**Claude Code 2.1.234: prompts, session titles and Esc**

Claude Code 2.1.234 changed three interface details. The user's own prompts began rendering markdown in the transcript (highlighted code blocks, inline code, lists) the same way replies do. Auto-generated session titles became short, specific names such as "Login button bug" rather than sentences restating the request, such as "Fix the login button on mobile". Esc in fullscreen mode stopped clearing a mouse text selection: the key interrupts or dismisses as usual, and the selection stays highlighted.